Some runs of a catalog-cleanup agent fail and others finish, though the code is identical. The agent belongs to an auto-parts reseller and executes scripts in a Claude Managed Agents cloud sandbox. One script calls Claude itself, using a key borrowed from a partner company's account.

The sandbox has `limited` network access, which makes a platform change the likely cause. On December 15, 2026, Anthropic reported that the Claude API had started rejecting more calls from Managed Agents cloud sandboxes with `limited` network access. Calls with another organization's API key or token were a named example. The errors reached sandboxes in stages, which can explain mixed results, and a run that still succeeds is no proof that its call is unaffected.

The developer lists every Claude API call made from inside those sandboxes, starting with the partner's key, and checks each against Anthropic's list of restricted calls and its steps for moving them.